"Where is my order?" emails eat the mornings of a woman who runs a two-person pet supply shop. For each one she opens three tabs to find the purchase, the payment and any earlier complaints before she types a word.

The ticket-deflector skill, part of the Claude Small Business plugin, does that lookup. It reads the customer's email, finds their order and history, and drafts a reply matched to the situation. By default it draws on Atlassian, Gmail, HubSpot, Notion, PayPal, RingEX Chat, Shopify, Square, Stripe and Zoho Desk.

She needs a Pro, Max, Ultra, Team or Enterprise plan, with the plugin added in Claude on the web or in the desktop app and her tools connected. To start the skill (a set of instructions for one task), she types `/` in the chat bar and picks ticket-deflector. She reads the draft before it goes out.